Farah's readiness check can look at a status code but can't parse a JSON body. To work around that, she started writing a wrapper script that reads the health response of her Claude Code autoscaler and translates it into pass or fail.

She can drop the wrapper. The orchestrator in a Claude Code self-hosted environment (public beta on Team and Enterprise plans) is the optional process that starts runners as sessions queue, and it offers an endpoint meant for HTTP readiness probes:

```
GET /readyz
```

It returns `200` when the most recent poll succeeded and `503` in any other case. The orchestrator's `/healthz` wouldn't serve here, since it returns `200` whenever the process is alive. `/readyz` requires Claude Code v2.1.341 or later.